**Not every environment needs a reinstall**

Some environments get through an early GKE upgrade with one small repair. Consider a cluster that runs self-hosted Claude Managed Agents, reached 1.37.2-gke.1325000 before the Agent Sandbox move ended, and now lists `v1beta1` only. Sort its environments by asking whether each install still uses `v1alpha1`. A yes leads to reinstalling that environment's sandbox chart. A no means the remaining job is to update owner references, so that deleted sandboxes don't leave volumes and Secrets behind, which is step 6 of the `v1beta1` move.